To notice that an owner login has come to resolve to another GitHub account, the `owner-liveness-sweep` action in anthropics/claude-plugins-community needs a record of the original. It keeps one entry per owner: the key is the lowercased login, and the value is the account id the login resolved to at the time of first recording. This map is called the baseline and is stored at `.github/owner-baseline.json`.